**Q: Quickest way to check that our LLM gateway routes Claude models, before involving Claude Code itself?**

Send a minimal Messages API request from Bash or Zsh:

```bash
curl -sS -w '\n%{http_code}\n' -X POST "https://llm-gateway.example.com/v1/messages" \
  -H "Authorization: Bearer <gateway-key>" \
  -H "anthropic-version: 2023-06-01" \
  -H "content-type: application/json" \
  -d '{"model": "claude-sonnet-4-6", "max_tokens": 1, "messages": [{"role": "user", "content": "."}]}'
```

Replace the URL with your gateway's. For `<gateway-key>`, use an administrative, test, or developer key that the gateway accepts; if it has no separate admin credential, issue yourself a developer key first. Set `model` to a Claude model name the gateway routes. Repeat the request for each model name Claude Code will request, including its background model. A `200` with a `content` field means the gateway reached the provider.